Some organizations reach Microsoft Foundry only through their own gateway or proxy, for example Azure API Management. The Claude add-ins for Excel, PowerPoint, Word and Outlook can keep their Foundry direct connection type and still pass through such a gateway. The admin takes the gateway's HTTPS base URL, including the path, such as `https://ai-gateway.example.com/foundry/anthropic`. A team that has configured Claude Code for the same gateway already has this value in `ANTHROPIC_FOUNDRY_BASE_URL`. In the add-in's manifest, the URL goes into the parameter `azure_base_url`.